**Which JSON Schema keywords survive in `input_schema`?**

*I've written plenty of JSON Schema. Before porting our MCP tools to Managed Agents custom tools, I want to know what the API refuses. Should I strip `additionalProperties` and `title`?*

Leave those two in. The `input_schema` of a custom tool in Claude Managed Agents (beta) takes the keywords MCP servers typically produce, and `additionalProperties` and `title` are among them.

Two groups of keywords get rejected, with different scopes. Reference keywords such as `$ref` are refused at any depth, so a single nested reference breaks the declaration and has to be inlined. The combinators `oneOf`, `anyOf` and `allOf` are refused when they sit at the top level of the schema. Rework any tool whose root schema uses one of those three before declaring it.